**`primary`, `secondary` and `danger` styles**

`primary`, `secondary` and `danger` are the three values of an action's `style` in the Actions Specification (v2) of the Claude Agent SDK email-agent demo, where an action is an operation that a user runs with one click in chat. `primary` marks the main recommended actions. `secondary` marks optional or alternative actions. `danger` marks destructive or risky actions, such as delete or bulk archive. The agent sets the value on each action it emits:

```json
"style": "primary"
```